**Briefing: what a `/analyze-swap-curve` report contains**

*What the command is.* `/analyze-swap-curve` belongs to the LSEG Financial Analytics Plugin, which is partner-built and lives in the anthropics/financial-services GitHub repository. Its job is to construct and analyze the interest rate swap curve, lay government yields and inflation breakevens over it, and find curve trade opportunities.

*What it measures.* The final step of the workflow computes three curve metrics. Two are slopes, the 2s10s and the 5s30s, named for the pair of maturities in years that each one spans. The third is the 2s5s10s butterfly, which involves the 2-, 5- and 10-year points.

*What trades it looks for.* Four types are named: steepener, flattener, butterfly and swap spread trades. The basis for identifying an opportunity is how current levels compare with historical norms.

*What is presented.* The command asks for four items. They are a swap curve table with the government overlay, the curve metrics, the real rate decomposition, and trade recommendations. Those recommendations carry DV01-neutral ratios, where DV01 refers to the change in value for a one-basis-point move in rates.

*What order to expect.* A reader meets the curve shape summary and key metrics at the top of the output, and the key metrics named for that position are the 2s10s and the butterfly. Detailed tables come after the summary, along with a trade idea section.